**Scenario: a customer wants to deploy the EFS template straight from the documentation**

A platform built on Claude is helping a customer connect its own Amazon S3 bucket for Enterprise Frontier Safeguards (EFS). The customer's engineer has copied the seven-role CloudFormation template out of Anthropic's documentation and asks three things before running it.

*"Can I launch this copy?"* No. The published template is for review only: it shows each role's full policy so that it can be read in advance. The file to run is the one from the **Connect storage** dialog box.

*"Will a setup check write among my real transcripts?"* The check uses the transcripts role with source identity `anthropic-efs-transcripts-check`, and all its S3 grants stay within `transcripts/test-setup/*`. The review copy shows the cleanup statement:

```yaml
- Sid: SetupCheckRemovesItsProbe
  Effect: Allow
  Action: ["s3:DeleteObject", "s3:DeleteObjectVersion"]
  Resource: {"Fn::Sub": "${RetentionBucket.Arn}/transcripts/test-setup/*"}
  Condition:
    StringEquals:
      aws:SourceIdentity: anthropic-efs-transcripts-check
```

Two sibling statements allow `s3:ListBucketVersions` on that prefix and `s3:PutObject` into it. The write is allowed only with SSE-KMS, the ARN of the stack's key and `If-None-Match`.

*"Can Anthropic's review role alter what my team answers?"* It cannot. The customer's responses are kept under `review-responses/`, where the review role has read and list access and no ability to write, change or delete. Its access to the other three review prefixes differs:

| Prefix | Review role writes | Review role has `s3:GetObject` |
|---|---|---|
| `review-cases/` | Yes | Yes |
| `review-summaries/` | Yes | No |
| `review-notices/` | Yes | No |
| `review-responses/` | No | Yes |

The role's `s3:ListBucket` grant covers `review-cases/*` and `review-responses/*`.